**Counting upward when the end point is unknown**

A Model Context Protocol (MCP) server may not know how much work an operation involves, yet the numbers it reports still have to go up. Repeating or lowering the figure from one progress notification to the next breaks a MUST in specification version 2026-07-28. After a notification containing the line below, the next one needs a value above 50, whether or not `total` is present. The field bound by this requirement is `progress`.

```json
"progress": 50
```